**When a Linear bridge resource was changed in the Console**

Suppose the agent or environment of the Linear × Claude Managed Agents bridge is changed or archived in the Console after provisioning. That is the situation behind one particular refusal from the `ant` CLI. The quickstart's CLAUDE.md instructs Claude to put the reason in front of the user first and only afterwards consider `--force`. The sign that this has happened is `ant apply` printing the words `refusing to apply`.